**Drifting uploads versus too many images**

Two image problems look alike but need different fixes on the Claude API. In one, an upload is re-encoded per request, its bytes shift, and a model with preserved thinking such as Claude Haiku 5.5 treats the history as edited, which invalidates later reasoning. In the other, images simply use too many tokens. The Files API addresses the first, re-fetched URLs included, by referencing the content through a `file_id`. It does nothing for the second, because the image's token cost is not reduced.